An operations analyst named Priya wrote a script that stops and opens a manual ticket whenever a chat removal fails, because she was unsure whether sending the same request twice was allowed. The tickets pile up, and several show a 503 with the same error code.

For the Claude API's Delete chat compliance endpoint, `DELETE /v1/compliance/apps/chats/{claude_chat_id}`, one failure is explicitly retryable: a 503 with error code `chat_delete_remote_sessions_unconfirmed`. The endpoint removes a chat's remote sessions first, and this code means that step could not be confirmed. In that case the chat stays unchanged, so the same request can be sent again.

Priya can teach her script to check for that exact code and retry instead of filing a ticket. A retry that succeeds permanently deletes the chat with its messages and files, and that cannot be undone.